**Q: Right now I paste "act like a patient math tutor" at the top of each message to Claude. Is there a better home for that instruction?**

Move it into the system prompt, the set of instructions you give Claude separately from the user's messages. For keeping Claude in character, the system prompt is the place to define both its role and its personality, and doing so sets a strong foundation for consistent responses. For your tutor it could read:

```text
You are a math tutor for adults returning to study.
Your personality: patient, encouraging and plain-spoken.
```

The first line covers the role, which is what Claude does. The second covers personality, which is how Claude comes across while doing it.